A maintainer of an open-source MCP server needs to check how it behaves under both the older and the newer generation of the protocol. Until now he has kept two throwaway test clients for the job.

The MCP Inspector web client handles both from one place. He opens the server's **Server Settings** from its row on the Servers screen and sets **Protocol Era** to `legacy`, `auto` or `modern`. The era affects what the interface offers: the Tasks tab, for example, appears for `capabilities.tasks` in the legacy era and for the tasks extension in the modern era.

In the same settings, **Log Level per Request** chooses the log level that a modern-era connection stamps on each outgoing request by default. Setting it to `off` opts out, which lets him test requests that carry no default level.